Three browser tabs of documentation are open on Wei's screen, and each one names the login credentials differently. She leads a small integration team and wonders whether she has to create three separate sets.

According to the Scribe skill in the partner-built Zoom plugin, Zoom's AI Services docs currently label credentials inconsistently. The same idea appears as `API key` / `API secret`, as `SDK key` / `SDK secret`, and as `Build platform credentials`. For implementation, the skill says to treat them all as the Build-platform JWT issuer/secret pair used to sign requests to Zoom Scribe, the transcription API. One value goes in the token's issuer claim and the other signs it.

The skill attaches a caution to this. Before shipping, Wei should verify the exact labels in the current portal UI.